Players of a trivia game chat with a Claude-powered host, and the studio knows almost nothing about them beyond a row number in its database. The developer wants Anthropic to tell players' requests apart but fears she has nothing to register them with.

She needs nothing more. A user profile on Claude Platform, which separates one end customer's Claude API requests from others, requires no identifying information to create or use. Every field is optional, so the body of `POST /v1/user_profiles` can be an empty JSON object:

```json
{}
```

Because this request has no `access_type`, it creates an `application` user profile, the type for end customers who use your product. The response returns the profile with its `uprof_` ID, which she sends on every request made for that player.